**`404` on credential retrieve, Claude Tag API, Python SDK. Nobody deleted it. What happened?**

Ask whether someone replaced the secret in claude.ai. Doing that gives a Claude Tag Bundle credential (a stored secret that lets Claude call an outside service from Slack) a new ID and retires the previous one, so the `apc_` value you saved now returns `404`. Updates made through the API don't have this effect, because they keep the ID.

List the Bundle's credentials to find the replacement. The results come newest first and include credentials that people added outside the API:

```python
import anthropic

client = anthropic.Anthropic()

credentials = client.beta.organization.claude_tag.bundles.credentials.list(
    "capp_011CZkZjLP1cWxj5EtMmdgbq"
)

for credential in credentials:
    print(credential.id, credential.display_name)
```

The key needs `read:claude_tag`. The Claude Tag API is in beta and open to Claude Enterprise organizations only.